Every body read on an async raw response is awaited in the `anthropic` Python SDK 1.x. Code from 0.x that called `r.parse()` plainly now writes `await r.parse()`. The old `r.text` attribute becomes `await r.text()`, and `r.content` becomes `await r.read()`. The reason is the new return type: on async clients, `.with_raw_response` gives back an object on which `parse()`, `json()`, `text()` and `read()` are coroutines, and that class is `AsyncAPIResponse`.